**With command chaining, am I right that each slash command stays tiny and a separate one ties them together?**

Yes, that is the pattern as described in the `advanced-workflows.md` reference of the command-development skill (plugin-dev plugin, Anthropic's `claude-plugins-official` repository). Individual Claude Code commands stay simple: `/format-code` just formats, `/lint-code` just lints, and `/test-all` just tests. A composition command, which the example calls a meta-command, orchestrates them. The example "Prepare for code review" command runs five commands in sequence, then compiles the results and prepares review materials:

```markdown
1. Format code: /format-code
2. Run linter: /lint-code
3. Run tests: /test-all
4. Generate coverage: /coverage-report
5. Create review summary: /review-summary
```